Cached thinking blocks on the Claude API are blocks of Claude's earlier reasoning that the prompt cache stored along with the surrounding conversation. Each time a request reads them from the cache, they count as input tokens. This holds even though the developer does not see that reasoning again. A token estimate for a cached conversation with thinking has to include these blocks.